**`AccessDenied` on `cloudwatch:GetMetricStatistics` in the issue poller**

The error `AccessDenied: User ... is not authorized to perform: cloudwatch:GetMetricStatistics` appeared while the long-horizon coding agent demo was being deployed to a new AWS account. Its cause was an IAM user whose only permissions were `sts:AssumeRole` and `sts:TagSession`, used directly instead of through an assumed role. All the other workflow jobs set `role-to-assume` correctly. The one that lacked it, as LEARNINGS.md in the archived anthropics/riv2025-long-horizon-coding-agent-demo repository records, was the `check-session-health` job in `issue-poller.yml`.